**Q: If I remove `permission_policy` from a custom tool in my `anthropic_beta_agent`, it goes back to `always_allow`, yes? We aren't on Amazon Bedrock today, though another team is.**

For your setup, yes. In the Anthropic Terraform provider's `anthropic_beta_agent` resource, `tools.custom.permission_policy` defaults to `always_allow`, and removing it from the configuration resets it to that default.

Amazon Bedrock is the exception, so the other team should expect different behavior. There, removing the attribute keeps the current value, but editing or moving the list entry can reset it. Take a custom tool that has this line:

```terraform
permission_policy = { always_ask = {} }
```

Deleting the line returns the tool to `always_allow` outside Bedrock. On Bedrock the tool keeps `always_ask`, although a later edit or move of its list entry can reset it.